# Troubleshooting: a large skill stays "Not reviewed" after Retry

**Applies to:** Claude Desktop on third-party (3P) with skill scanning on.

**Symptom.** A user saves a skill or plugin of around 1 MB. It shows **Not reviewed**, meaning that the scan produced no result and the saved version can't be used. Clicking **Retry** changes nothing.

**Possible cause.** Text of that size can run past 200K tokens, and scanning it relies on the model's 1M-token context window. If the inference provider or gateway rejects such long requests, the scan fails and every retry fails with it. On versions before 20.10192.0, the user also loses the way back to the earlier version of an edited skill.

**Fix.** Keep the smaller limits, so that skills are capped at 100 KB per text file and 400 KB of text, and plugins are scanned in parts under 400 KB.

1. If you use model discovery, first list every model that you offer in `inferenceModels`.
2. Set `supports1m` to `false` on each Claude Opus 5.5 and Claude Sonnet 5.5 entry.
3. Do the same on each Claude Opus 5.6 and Claude Sonnet 5.6 entry before computers update to Claude Desktop 19.56994.0 or later.

Users' sessions and the model picker act as though the entry didn't set `supports1m`.

**Gateway alternative.** With model discovery and a gateway, the gateway can instead return this in its model list for Claude Opus 5.5, Claude Sonnet 5.5, Claude Opus 5.6, and Claude Sonnet 5.6:

```
supports_1m: false
```